In the corporate-legal plugin of Anthropic's claude-for-legal GitHub repository, `tabular-review` is the skill that extracts data points from a batch of documents. It produces a table with one row per document and one column per data point. Its job differs from that of a sibling skill, `diligence-issue-extraction`, which finds issues. The `tabular-review` skill file puts the division in one line: "`diligence-issue-extraction` finds issues; this extracts data points."